A trade secret case has landed with Yuki Tanabe, an intellectual property litigator. The discovery includes ordinary scheduling emails and invoices, but also pages that spell out her client's secret manufacturing formula. She wants help building a timeline and is hesitating over the upload button.

Claude can build chronologies and find patterns in discovery documents, and cases with truly confidential information call for a decision beforehand. Where a case involves material such as trade secrets or highly sensitive personal data, there are two approaches to consider. One is to redact the sensitive details before uploading the documents to Claude. The other is to use Claude only for the non-sensitive portions of discovery.

Yuki could black out the formula wherever it appears and upload the redacted set, or she could give Claude just the emails and invoices and review the formula pages herself.